**Our MCP server calls `roots/list` on the client and refreshes whenever it sees a roots-changed notification. Does that survive the stateless redesign?**

Neither part survives in SEP-2575, the Model Context Protocol proposal created 2025-06-18. `roots/list` is removed as a top-level server-to-client RPC. A server that needs the client's roots MUST ask for them through the `ListRootsRequest` mechanism of MRTR, described in SEP-2322; MRTR is how server-initiated requests work in this design, scoped to a specific client request. `notifications/roots/list_changed` is removed too, because the server fetches roots on demand via MRTR and has no need to be told about changes. SEP-2575 is a historical record of the accepted design, so confirm the details in the current MCP specification.